**`tool_search_tool_regex` and `tool_search_tool_bm25`: names and types**

`tool_search_tool_regex` and `tool_search_tool_bm25` are the `name` values of the two variants of the Claude API's tool search tool, a server-side tool that lets Claude discover tool definitions on demand. Each name pairs with a dated `type`, and the pair is declared as an entry in the request's `tools` array:

```json
{"type": "tool_search_tool_regex_20251119", "name": "tool_search_tool_regex"}
```

```json
{"type": "tool_search_tool_bm25_20251119", "name": "tool_search_tool_bm25"}
```

The first searches with regex patterns and the second with natural language queries. Both are available on Claude 4.5 and later models.